Two lists have drifted apart in a medical-office sublease manager. One tells Claude what to pull from each piece of a long sublease, and another, edited later by someone else, shapes the merged result. The Python developer wants a single place to define what matters.

Anthropic's meta-summarization example for the Claude API, which summarizes chunks and then combines the summaries, uses one `details_to_extract` list at both stages. First, it goes to `summarize_document()`, the function that summarizes one chunk:

```python
summarize_document(chunk, details_to_extract, model=model, max_tokens=max_tokens)
```

Second, it is joined with newlines and inserted into the final prompt:

```python
details_to_extract_str = "\n".join(details_to_extract)

final_summary_prompt = f"""
...
Focus on these key aspects:
{details_to_extract_str}
...
"""
```

The example's default model is Claude Opus 5.6 (`claude-opus-5-6`). With this design, adding one aspect to the list changes both the chunk prompts and the combining prompt.